The infrastructure pipeline of a real-estate listings site switched credentials yesterday. Today `terraform plan` halts with this error:

```text
Cannot tell whether the resource exists
```

The configuration manages service accounts and federation rules with the Anthropic Terraform provider. On the Claude API, a federation profile or login without `org:admin` gets "not found" for service accounts, workspace service accounts and federation resources. So does an `org:admin` login whose owner has stopped being an organization admin. Terraform can't tell from that answer whether resources it already manages still exist, so `terraform plan`, `terraform apply` and `terraform destroy` all stop, and the resources stay in state.

The repair is on the credential side. The team gives the provider block that manages those resources a credential with `org:admin`, makes sure that the credential's user or service account has the admin organization role, and runs the command again.